If a Claude API request fails in the Go quickstart, the program stops at `log.Fatal(err)`. The error is the second value returned by the call:

```go
client := anthropic.NewClient()

message, err := client.Messages.New(context.Background(), anthropic.MessageNewParams{
	Model:     anthropic.ModelClaudeOpus5_6,
	MaxTokens: 1000,
	Messages: []anthropic.MessageParam{
		anthropic.NewUserMessage(anthropic.NewTextBlock("Why is the sea salty?")),
	},
})
if err != nil {
	log.Fatal(err)
}
```

The `anthropic` prefix comes from importing `github.com/anthropics/anthropic-sdk-go/v2`, the Anthropic Go SDK, alongside `context`, `fmt` and `log`. The full program goes on to print the text blocks of `message`, and it lives in a module created by `go mod init claude-quickstart`.